**The `organization_ids[]` filter**

`organization_ids[]` narrows a parent organization's report on the Claude API's beta Get Cost By Dimension endpoint to selected child organizations. Entries are organization UUIDs or `org_` IDs, up to 100. The API key must have been created at the parent organization level. An ID that doesn't belong to one of the parent's children matches nothing. Child organizations with HIPAA readiness enabled are left out of the report, and naming one returns a 400 error. Adding `group_by[]=organization_id` breaks cost out per organization.

```http
GET /v1/organizations/analytics/cost?starting_at=2026-09-01T00:00:00Z&organization_ids[]=org_...&group_by[]=organization_id
anthropic-beta: analytics-usage-cost-2026-08-24
```